Mei copies Claude Code's to-do items onto her team's board by hand: one card when a piece of work is added, and a move to "done" when it is checked off. The board is always behind.

Claude Code hooks can keep it current. A hook is a shell command, HTTP endpoint, MCP tool call, LLM prompt or subagent that runs automatically when a lifecycle event fires. Two events concern tasks. `TaskCreated` fires when a task is being created via `TaskCreate`. `TaskCompleted` fires when a task is being marked as completed.

Mei registers one handler on `TaskCreated` that adds a card and another on `TaskCompleted` that moves it. As command hooks, both read JSON context about the event from stdin. The creation event is tied to `TaskCreate`, so it reflects tasks made through that route.